**We run Managed Agents with MCP tunnels and the pre-built self-hosted workers. Can that setup move unchanged to Claude Models on Google Cloud (Anthropic managed)?**

Not unchanged. Managed Agents itself works on this platform, but two parts of your design differ. MCP tunnels aren't available there at all, so anything that depends on one needs rethinking before the move. Self-hosted workers are possible, but you write them yourself. The usual steps for environment keys and for the pre-built workers don't apply on this platform, and the `ant` CLI's `ant beta:worker` command isn't supported on it. Plan for the work of building your own worker code. Remember too that the platform uses a new Anthropic organization, so your existing Managed Agents resources stay behind in the old one.